On his first week with a new team, Devon keeps a sticky note listing everything his colleagues said Claude Code could do on request. Some entries came with the tool, some a teammate wrote, and some arrived with add-ons. He can't remember which is which.

The `/` menu in Claude Code replaces the note. Typing `/` at the prompt shows the commands available to him, and any letters typed after the slash filter the list. The menu draws on several origins at once: built-in commands, skills (both the bundled ones and those that users author), and commands contributed by plugins and by MCP servers. Devon doesn't need to know where a command came from in order to find it. He types `/`, adds a few letters of the name he half remembers, and picks from what remains.